To avoid clicking through settings screens, a developer at a parking-permit software company has started writing browser automation that logs in, fills out the encryption key form, and picks a workspace. It breaks whenever a page loads slowly.

Claude Platform has a supported route for this. The Admin API is the scripted alternative to the Claude Console for the Claude side of setting up a customer-managed encryption key (CMEK), which means adding the key and attaching it to a workspace. The Azure Key Vault side has its own Azure CLI commands for creating the key and granting Anthropic's service principal access. Attaching a key to a workspace can't be undone, because the key can't be removed or replaced, so the script should target the intended workspace and key.